**BM25: what is it, and what does the name stand for?**

BM25 stands for Best Match 25. It is a popular algorithm for lexical search in retrieval-augmented generation (RAG) pipelines. Lexical search means classic text search that matches exact terms, as opposed to semantic search, which uses embeddings and vector databases to match by meaning.

The algorithm gives more importance to rare query terms than to common ones and returns the chunks containing more instances of the important terms. Anthropic's Claude with Google Cloud's Vertex AI course uses BM25 as the lexical half of a hybrid search, running it alongside semantic search so that exact terms such as incident IDs are found.